Priya, a cloud engineer, wants to know why an autonomous coding agent would write infrastructure code before any real application logic. She is reading Anthropic's GitHub repository anthropics/riv2025-long-horizon-coding-agent-demo, an archived demo built for AWS re:Invent 2025.

Its ONBOARDING.md describes a CDK-first phase flow, where CDK is the AWS Cloud Development Kit. Phase 1 sets up the monorepo, the shared Zod schemas and `tests.json`, the file that tracks which tests pass or fail. In Phase 2a the agent writes the CDK stack and only stub Lambda handlers, then commits and pushes. That push triggers the `deploy-infrastructure.yml` workflow.

The full handlers come later, in Phase 2b, once deployment has succeeded and the agent can read the deployed `ApiUrl`. Stubs let the infrastructure deploy first.